**Running model calls through the company's own cloud account**

An engineering director named Samuel manages all infrastructure through one AWS account and wants the model calls from his team's coding sessions to run there too. The team already uses Claude Code self-hosted environments (public beta on Team and Enterprise plans), where a runner process executes cloud sessions on their own machines.

The runner can be configured for Amazon Bedrock or for Google Cloud's Agent Platform, formerly Vertex AI. Its sessions then call the model in the organization's cloud account, with its cloud credentials. For Bedrock, the runner's environment gets `CLAUDE_CODE_USE_BEDROCK=1` and `AWS_REGION`.

This moves model requests only. The runner keeps polling Anthropic for sessions, and every session still sends its event stream, which carries prompts, responses, and tool results, to `api.anthropic.com`. The plan requirement and the Zero Data Retention exclusion for self-hosted environments continue to apply.